**Q: My `canUseTool` handler approves a lot of things programmatically. In auto mode, one request arrived with `autoModeUnchecked` set. Can I treat it like the rest?**

Send that one to a human. In the Claude Agent SDK for TypeScript, `"auto"` is the permission mode in which a model classifier reviews actions such as shell commands and network requests. The `autoModeUnchecked` option is present when Claude Code asks your app in place of auto mode's safety check, and the request should be shown to a person.

Its type is the literal `true`, so it is either `true` or absent, and `if (options.autoModeUnchecked)` is enough to detect it. It relates to `askWhenAutoModeCannotCheck` and requires Agent SDK v0.3.339 or later.